**I have two days budgeted for moving from Claude Opus 4.7 to Claude Opus 4.8. Where should the time go?**

Spend little of it rewriting prompts. Claude Opus 4.8 performs well on prompts written for Claude Opus 4.7 with no changes, so start by running what you have.

Put the time into the effort parameter, which trades intelligence against token spend, speed and cost. Effort is likely to matter more for Claude Opus 4.8 than it did for any previous Opus model, and the upgrade is the moment to experiment with it actively. Reasonable first settings are `xhigh` for coding and agentic work and at least `high` for most intelligence-sensitive tasks. Try the other levels from there.